A prominent menu item can satisfy one of the criteria in the GNU General Public License version 3. What an interactive user interface needs is a convenient, prominently visible feature that shows an appropriate copyright notice and informs the user of three things: the absence of warranty, apart from any warranties actually provided; the ability of licensees to convey the work under the license; and the way to view a copy of the license. An interface with such a feature is said to display "Appropriate Legal Notices".